A technical writer at a logistics firm has inherited a long project-notes file that Claude Code uses for context. Its paragraphs explain at length what the code already makes plain, and she wonders whether to expand it further or cut it down.

The claude-md-improver skill in Anthropic's CLAUDE.md Management plugin advises cutting. Its tip, titled "Keep it concise", says that "CLAUDE.md should be human-readable; dense is better than verbose". CLAUDE.md is the file that supplies Claude Code with project context, so the writer should aim for short content that a person can still read easily.

The skill applies the same standard when it audits a file. Conciseness is one of its quality criteria, checked by asking whether the file is free of verbose explanations and obvious information. Its update guidelines also avoid verbose explanations when a one-liner suffices, and avoid restating what is obvious from the code.